**What to look at first when Agent Battle fails**

Evidence comes before any fix on a broken Agent Battle machine. Claude is told to list the processes (`java` with `server.jar`, `node` with `bot.js` or `server.mjs`, and `cloudflared`), request the Minecraft bot's state from `http://localhost:8088/state`, check relay registration, query the event server's leaderboard endpoint, and read recent errors in `/tmp/mc-server.log`, `/tmp/mc-bot.log` and `/tmp/event-local.log`. All of these are run, and the diagnosis is reasoned from their output. This sequence is the health check that opens the workshop's `cwc-fix` command in the anthropics/cwc-workshops repository.